No beta header has to be added when managing custom Claude skills from version 2.x of the Anthropic Python SDK, and a plainly constructed client is enough:

```python
from anthropic import Anthropic

client = Anthropic(api_key=API_KEY)
```

Here `API_KEY` holds your Anthropic API key. The reason, as given in the October 15, 2025 Claude Cookbook notebook "Building Custom Skills for Claude", was that the Skills API had general availability (GA) status in SDK 2.x. That API is reached through `client.skills`.